The 2026 State of AI Agents Report, from Anthropic, defines AI agents by contrasting them with traditional software. Traditional software, the report says, waits for human input. Agents instead reason through problems, make decisions and take action autonomously. The report describes the work they handle as covering everything from multi-step coding workflows to cross-functional business processes.